A shell script that manages Claude federation issuers and rules with curl has one extra job before its first Admin API request: trading its JWT for a bearer token. No special admin procedure is involved, since the script goes through the standard token exchange that every Workload Identity Federation workload uses. What comes back is short-lived and carries the `org:admin` scope. On the requests that follow, the script places it in the header `authorization: Bearer`.